**Q: So I've got two test machines running our Zoom Probe SDK page. One gives no media diagnostics at all, and the other fails only on video. Same bug?**

The two symptoms point in different directions in the fast decision tree of the Probe SDK preflight runbook, a file in the partner-built Zoom plugin in Anthropic's knowledge-work-plugins repository.

Getting no media diagnostics points to denied permissions or an insecure context. One of the runbook's quick probes fits here: confirm that the permissions prompt appears and resolves as expected.

Failing video diagnostics point to a mismatch between the renderer and its target, or to an unsupported renderer type. The runbook has you confirm early whether the renderer target is `video-tag` or a canvas-based renderer.